**When should my code read a Managed Agents session's usage, and what will be in it?**

Fetch the session after it goes idle (`"status": "idle"`) to get the latest totals. In Claude Managed Agents (beta), the session object's `usage` field is cumulative for the whole session and holds token counts, list cost, active time, and server tool use:

```json
{
  "id": "sesn_01...",
  "status": "idle",
  "usage": {
    "input_tokens": 5000,
    "output_tokens": 3200,
    "cache_read_input_tokens": 20000,
    "cache_creation": {
      "ephemeral_5m_input_tokens": 2000,
      "ephemeral_1h_input_tokens": 0
    },
    "list_cost": {"amount": "187", "currency": "USD"},
    "active_seconds": 342.5,
    "server_tool_use": {
      "web_search_requests": 3,
      "web_fetch_requests": 0
    }
  }
}
```

That makes seven members: `input_tokens`, `output_tokens`, `cache_read_input_tokens`, `cache_creation`, `list_cost`, `active_seconds`, and `server_tool_use`. The C# and Go SDKs name the field `Usage`.